Invitation-only access was the condition attached to a Claude research preview announced on April 7, 2026. A security team interested in it could not simply turn it on, because the preview was gated. It was offered for cybersecurity work on the defensive side and formed part of Project Glasswing. The name of this research preview is Claude Mythos Preview.